Too many keys, an overly long key or value, or a reserved key in `metadata` will cause a request to the Claude platform's beta Environments API to fail with HTTP 400. Every problem is named in the error message, so a caller can see what to fix. This failure is reported under the code `invalid_metadata`.

```
error_code: "invalid_metadata"
```